Prompt caching in Claude Code, Anthropic's agentic coding tool, was improved in two nearby releases. Version 2.1.86 removed dynamic content from tool descriptions, which improved the prompt cache hit rate for users on Bedrock, Vertex and Foundry. Version 2.1.84 made global system-prompt caching work when `ToolSearch` is enabled, and that change also covered users who have MCP (Model Context Protocol) tools configured.